**An Opus advisor with Sonnet or Haiku executors**

A Claude Opus model is a suggested advisor for two executor families in the advisor tool (beta), where the executor does the task and the advisor supplies plans. Alongside Sonnet on complex tasks, Opus keeps total cost similar or lower. Alongside Haiku, the cost rises above Haiku alone but stays below that of switching the executor to a larger model. Because results vary by task, evaluate the pairing on your own workload.